**Replies appear all at once behind a Bedrock gateway**

When Claude Code on Amazon Bedrock shows each reply only after it finishes, turn after turn, a gateway may be making two changes together: removing the `Content-Type` header and converting the stream to server-sent events. Claude Code expects Bedrock's event stream, fails to decode the body, and takes a slower non-streaming path. You can reconfigure the gateway to forward body and header untouched. Alternatively, tell Claude Code to parse server-sent events by setting `CLAUDE_CODE_DISABLE_BEDROCK_CONTENT_TYPE_DEFAULT=1`.